Beatriz's organization has several AWS accounts, and a ticket asks her to finish the Amazon Bedrock sign-in settings for Claude Desktop on 3P, the third-party inference deployment. One value is still blank, and she is unsure whether it wants an account name or a number, and for which account.

The key is `inferenceBedrockSsoAccountId`, shown as **AWS SSO account ID** in the in-app configuration window. It is a string, available since version 1.6259.0, and it holds the 12-digit ID of the AWS account assigned to users in IAM Identity Center.

```xml
<key>inferenceBedrockSsoAccountId</key>
<string>123456789012</string>
```

It is one of the four keys for in-app AWS sign-in, along with `inferenceBedrockSsoStartUrl`, `inferenceBedrockSsoRegion` and `inferenceBedrockSsoRoleName`. Beatriz sets it in an MDM profile, which needs no user approval; delivery by a bootstrap server would make it subject to consent.